**Q: Where's the switch for restricting Claude Desktop extensions? Can't find it.**

It's the Allowlist toggle in your organization's connector settings. The desktop extension allowlist is available to Owners and Primary Owners of Team and Enterprise plans. To enable it:

1. Open Claude Desktop.
2. Click your initials or name in the lower left corner.
3. Go to Organization settings > Connectors.
4. Switch to the "Desktop" tab.
5. Toggle Allowlist on.

The toggle is off by default. If your organization previously configured Enterprise policy controls at the user-machine level, those override the in-app allowlist, so confirm that `isDesktopExtensionDirectoryEnabled` and `isDesktopExtensionEnabled` are not set to "false".